**Q: Our job has been downloading the same eligibility list version from the Claude API, and now it gets a 404 with `eligibility_list_file_retired`. I thought a version's file stayed downloadable. What do we do?**

A version's file can be retired, and that is what this code reports. The Download Eligibility List endpoint (`GET /v1/user_profiles/eligibility_lists/{eligibility_list_id}/content`) returns HTTP 404 with `eligibility_list_file_retired` in `error.details.error_code` when the file for the requested version has been retired.

The fix is to list the versions again and download the newest one. Check the new copy's length and SHA-256 against that version's `file.size_bytes` and `file.sha256`. This beta endpoint needs `platform-efs-attestation-2026-11-05` in the `anthropic-beta` header and works only for platforms Anthropic has approved.